**Worked example: an image with no Content Credential**

An editor receives a chart as a JPEG and wonders whether Claude made it. She runs it through the free Claude Content Checker, which tests whether a file contains a Claude-issued Content Credential. That credential is signed provenance metadata, following the Coalition for Content Provenance and Authenticity (C2PA) open standard, that Claude attaches when it generates a supported file type such as a PNG or JPEG. The checker finds none.

**Step 1: read the result narrowly.** No credential was found in this copy of the file. That outcome leaves open whether the chart was AI-generated or AI-processed, since Claude's output can lack a detectable mark for several reasons.

**Step 2: trace the file's history.** The contributor explains that Claude generated a PNG, that he took a screenshot of it, and that he then converted the screenshot to JPEG. Because the credential is metadata attached to the file, it can be stripped by format conversion, re-saving, screenshots or other means. Either of his steps could account for the missing mark.

**Step 3: consider how the original was produced.** Even an untouched file may carry no detectable mark if it came through a platform, feature or file type that didn't support that marking type. Content Credentials apply only where a platform offers Claude's file generation features, namely the Claude apps and Claude Platform (API), including Claude Platform on AWS and Claude in Microsoft Foundry.

**Step 4: check the original.** The editor asks for the PNG and runs it through the checker, which finds a Claude-issued credential. A detected mark indicates that Claude may have generated or processed the file. It does not confirm full provenance, because the underlying data may have come from elsewhere.